**Somebody on our team remembers the `request_uri` from Sign in with Claude being good for an hour. Is that right?**

No, it lasts 600 seconds, which is ten minutes. When your back end sends a pushed authorization request (a server-side POST of the authorization values to `https://auth.claude.com/v1/oauth/par`), the server answers with HTTP 201 and states the lifetime in the body:

```json
{
  "request_uri": "urn:ietf:params:oauth:request_uri:EXAMPLE",
  "expires_in": 600
}
```

The `request_uri` is a URN that refers to the values you pushed, and the browser carries it to `/oauth/authorize` along with your client ID. The intended pattern pushes a request when the user clicks the sign-in button and answers that click with the redirect. Because Sign in with Claude is a beta service, its behavior can change.